**Haiku and keep-tail compaction: which versions, and where?**

One version qualifies, Claude Haiku 5.5, and it is listed wherever the feature is offered. Keep-tail compaction summarizes the older turns of a conversation and sends the recent ones word for word after the summary block. It is in beta on the Messages API and requires `compact-2026-09-04`.

Claude Haiku 5.5 appears on the lists for the Claude API, Amazon Bedrock, Amazon Bedrock (bedrock-runtime), Claude Platform on AWS, Claude Models on Google Cloud (Google managed), Microsoft Foundry (hosted on Anthropic) and Microsoft Foundry (hosted on Azure). No other Haiku model is listed on any of them. On bedrock-runtime, you use the InvokeModel API and send the beta in the request body.